Ai-jen Poo, co-founder and president of the National Domestic Workers Alliance, distinguished two levels of benefit when discussing Ask Aya, the alliance's Claude-based support tool for domestic workers. "There is a level of empowerment that can be achieved individually and supported by technology," she said in Anthropic's customer case study on the organization. She then set a second level beside it: "But there is a different level of impact that can be achieved in community."